Validate Plugin Marketplace Repository, a Plugins API endpoint for Claude Enterprise organizations, handles plugin sources located outside the marketplace according to their host. Sources on GitHub are fetched anonymously, so a private one is reported either as not found or as needing a GitHub sign-in. Sources on any other host are not fetched during validation; the report instead notes that they will be checked when the marketplace actually synchronizes into claude.ai.